**Q: We're about to install the legal-clinic plugin from claude-for-legal. My understanding is that every clinic gets the professor's review queue switched on automatically. Correct?**

No. The supervisor-review-queue skill in Claude for Law School Clinics is optional. It is active only when the supervision style recorded in this file is "formal review queue":

```
~/.claude/plugins/config/claude-for-legal/legal-clinic/CLAUDE.md
```

With any other style, the skill stays dormant. The formal queue, which holds student work until the professor approves it, is one of three supervision models. The plugin's cold-start interview asks the supervising professor which model they want. The professor makes that decision at setup and can change it later, so the first answer is not permanent.